**`rate_limits.device_authorization`**

`rate_limits.device_authorization` sets a per-IP rate limit on the Claude apps gateway's unauthenticated device-authorization endpoint, part of the device-grant sign-in flow. Its `max` defaults to 30 and its `window_seconds` to 600. Raise it for a large organization whose developers share an egress IP or sit behind NAT. The gateway's rate limits cover only the device-grant sign-in flow and don't apply to `/v1/messages` inference. This `gateway.yaml` snippet spells out the defaults:

```yaml
rate_limits:
  device_authorization:
    max: 30
    window_seconds: 600
```